**I assumed all per-request data, including our request id, should move into the context message in a commerce-agents setup. Is that the rule?**

Not for the request id. The commerce-prompt-caching skill in Anthropic's commerce-builder plugin warns that anything per request placed in the static system block or the tool list breaks a prompt cache hit, and it names five examples: a name, a cart count, a page, a clock and a request id. The first four go in the context message, the system-role message that the reference agents render once per turn with `build_dynamic_context(...)`, wrap with `context_message(...)` and append after the user's message. A request id, the skill says, "belongs nowhere", so it stays out of the static block, the tools and the context message alike.